**How to take a workflow from description to results with Workflow Builder for GoHighLevel**

Four skills in the Workflow Builder for GoHighLevel plugin, listed in the Claude marketplace, can be used one after another to build, inspect, launch and measure a GoHighLevel workflow. The behavior below is what the plugin's listing describes for each skill.

1. **Describe the workflow.** Give a plain description of the automation you want. The `design-automation` skill turns it into a complete workflow with a trigger, waits, conditions and ready message texts. It checks the workflow and, after your approval, saves it as a draft.

2. **Ask for a check on mistakes.** The `audit-automation` skill looks for problems such as no stop after a reply, double messages, texts at night, missing consent, gaps and dead ends. For each mistake it finds, it gives the fix.

3. **Put the workflow live.** Say publish, activate, turn on, launch or go live, and `publish-automation` is the skill that applies. It runs a last check and needs a separate yes from you before the workflow goes live. The same skill also takes a workflow off.

4. **Review the performance.** To learn how many people the workflow reached, use `check-automation-results`. It shows how many people entered, finished, replied or left, and it identifies which steps fail and why.